# Design note: unset fields in Compliance API activities

**Context.** We store activities from the Compliance API feed (`GET /v1/compliance/activities`) in our own tables. Several fields are set only under a stated condition, so their columns must be nullable, and an empty column must never be read as `false`.

**IP ranges.** On `org_ip_restriction_updated`, which records an update to an organization IP restriction, `previous_ip_range` holds the range as it stood before the change. The field is absent unless the range itself was changed. An update that touched something else leaves our column empty.

**Sign-in page visibility.** On `org_idp_connection_updated`, which records a changed setting of an identity provider connection, `shown_at_sign_in` reports whether the sign-in page offers the connection after the change. It has a value only when `action` is `shown_at_sign_in_changed`. A rename therefore tells us nothing about visibility.

**SCIM restriction.** The same activity sets `sso_restricted_to_scim_directory_members` only when `action` is `sso_restricted_to_scim_directory_members_changed`. A value of `true` means that, after the change, sign-in with the connection is limited to people whom its SCIM directory lists as active. Primary owners and parent organization owners are exceptions to that limit, and our report text must say so.

**Organization identifiers.** When a connection is deleted, `org_idp_connection_deleted` can list the removed group-to-role mappings in `role_mappings_removed`. The `organization_id` of each entry ("org_01Ab...") is deprecated, and `organization_uuid` is the field to use. Events recorded before `organization_uuid` existed do not set it.

**Decision.** We branch on `action` before reading either boolean, treat a missing key and `null` alike, and key role mappings on `organization_uuid`, keeping `organization_id` for older events.